**Sonnet versions for EFS on customer traffic? And does Bedrock count?**

Four Sonnet models qualify: Claude Sonnet 5.6, Sonnet 5.5, Sonnet 5 and Sonnet 4.6. They support Enterprise Frontier Safeguards (EFS) for customer traffic on the Claude API and on Claude Models on Google Cloud (Anthropic managed), through the Messages API, in beta.

Bedrock doesn't count. No Sonnet model is listed for Amazon Bedrock (bedrock-runtime), and the same goes for Claude Models on Google Cloud (Google managed); each of those lists Claude Fable 5.2, 5.1 and 5 only. With EFS, your eligible customers' safety data stays in a bucket held by you or the customer, and your company needs Anthropic's approval to offer it.